A translator in Tel Aviv drafts product copy by chatting with Claude in Claude Desktop. Her messages are in Hebrew, but brand names and technical terms stay in English, and the chat comes out jumbled when the two writing directions meet in one reply. She wants answers she can read in order.

Rtl Chat Fixer, a plugin listed in the Claude marketplace, addresses this problem. RTL stands for right-to-left, the direction in which Hebrew is written. According to its listing, the plugin fixes jumbled RTL text in Cowork and Claude Desktop chat. It works by teaching Claude how to structure mixed-direction responses, and it covers Hebrew, Arabic, Persian, Urdu and other RTL languages. The translator can get it from the plugin's marketplace page, which has an "Add to Claude" link.